`C:\ProgramData\ClaudeCode\managed-settings.json` was a deprecated fallback location for Claude Code's managed settings on Windows. Claude Code 2.1.75, released March 13, 2026, removed the fallback and labeled the removal a breaking change. From that version on, administrators had to keep the managed settings file at this path:

```
C:\Program Files\ClaudeCode\managed-settings.json
```